Not every Claude Messages API response is a finished answer. When Claude wants the developer's application to run a tool (a client tool, such as a custom `get_weather`), the response describes the call in a `tool_use` block, and several of those blocks can arrive together. The application's part is to perform the operation and return the output as a `tool_result`. The signal that a response is of this kind is:

```text
stop_reason: "tool_use"
```